**github-mcp-server in Claude Desktop on third-party inference**

github-mcp-server is GitHub's open-source MCP server. Claude Desktop deployed on third-party inference (3P) uses it to work with an organization's repositories, issues, pull requests and other GitHub data. An admin can reach it through a remote connector, hosted by GitHub, or a local connector, built into the desktop app. In both setups the device communicates with GitHub, and neither GitHub data nor tokens travel through Anthropic's infrastructure. Whatever Claude reads from GitHub does enter the conversation, and the conversation is sent to the organization's inference provider.